**Telling Claude Desktop on 3P where your identity provider is**

For gateway sign-in, Claude Desktop on third-party (3P) locates an identity provider either through OIDC discovery or through explicit HTTPS endpoints. For discovery, strip `/.well-known/openid-configuration` from the discovery URL, add a trailing slash if the document's own `issuer` has one, and enter the HTTPS result as `issuer`. Otherwise supply `authorizationUrl` and `tokenUrl`. Either way, the desktop app registration (public client, PKCE) must be identified by `clientId`. All four attributes belong to `inferenceGatewayOidc`, which is deprecated but still works.